**Inherited a Claude API codebase. One tool definition has `"allowed_callers": ["code_execution_20260120"]` and I don't know what that line is for.**

That line opts the tool into programmatic tool calling, the feature where Claude writes code in a code execution container and the code calls your tools. `allowed_callers` states which contexts can call a tool, and the value `["code_execution_20260120"]` makes it callable from within code execution. Omitting the field gives the default, `["direct"]`, which guides Claude to call the tool directly. The request also needs the code execution tool at `code_execution_20260120` or later.

Treat the field as guidance for Claude. It is not a hard API-level block on direct calls and should not serve as a security boundary, so keep your client ready to handle a direct `tool_use` for that tool.